An accounting-automation platform saved a copy of Anthropic's list of who is eligible for Enterprise Frontier Safeguards (EFS) when it launched. An engineer now plans to refresh that list and automatically cut off any existing client who no longer appears on it.

Refreshing is right. A platform offering EFS should check for a new version of the eligibility list and use the newest one for customers it hasn't marked as eligible yet.

The automatic cutoff is wrong. A customer who was eligible when the platform first served them with EFS stays eligible even after coming off the list, unless Anthropic tells the platform otherwise. The engineer applies the latest list only to unmarked clients, and clients who qualified when first served keep their eligibility when a new version drops them.